**Dynamic server management in MCP hosts**

Dynamic server management is a Model Context Protocol (MCP) client practice that applies progressive discovery, the loading of tool definitions only as needed, to entire servers. An MCP host application that uses it does not connect to every configured server at startup. It maintains a registry of available servers along with high-level descriptions of them, connects to a server only when the model determines that it needs that server's capabilities, and disconnects servers that are no longer relevant to the current task, which frees context.